**Java, Claude Managed Agents: I have a session file's entry. How do I get its bytes onto disk?**

Call `client.files().download(entry.id())` in a try-with-resources block and copy `download.body()` to a path:

```java
try (var download = client.files().download(entry.id())) {
    Files.copy(download.body(), outDir.resolve(entry.id()), StandardCopyOption.REPLACE_EXISTING);
}
```

Watch the namespace. In the Anthropic Java SDK, upload and list go through `client.beta().files()`, while this download goes through `client.files()`. Here `entry` is an item from the session-scoped beta file list and `outDir` is a directory you created with `Files.createDirectories(...)`. Before downloading, skip entries where `entry.downloadable().orElse(false)` is false, because the list includes files you mounted. The target name is the file ID because the agent or the uploader picked `entry.filename()`.